Stopping a Claude Enterprise MCP tunnel stack without `helm uninstall` means finishing the removal yourself after the pods have been deleted. Scale to zero and wait, using your install name if it is not `mcp-tunnel`:

```bash
kubectl -n mcp-tunnel scale deployment/mcp-tunnel --replicas=0
kubectl -n mcp-tunnel wait --for=delete pod --timeout=330s \
  -l app.kubernetes.io/instance=mcp-tunnel,app.kubernetes.io/component=gateway
```

This form, with no uninstall and no `&&`, is the one for Argo CD and `kubectl apply`. A `kubectl apply` user then removes from the cluster the resources listed in the install's manifests. An Argo CD user disables automated sync before running anything and afterward deletes the install's Application.